At a furniture manufacturer, the Microsoft 365 labels are nested: one broad label has three narrower ones beneath it. The administrator setting up Claude picks the broad one and wonders whether the three underneath are now covered too.

They are not. In the public beta for Claude Enterprise plans announced on November 18, 2026, an organization picks Microsoft Purview sensitivity labels, and Claude won't read the content of Microsoft 365 files and email that carry them, on a best-effort basis. Blocking a parent label doesn't block its sublabels, the narrower labels nested under it, so each sublabel must be picked on its own. To cover all four, an Owner adds the parent and each of the three sublabels separately under Organization settings > Data and privacy > Blocked sensitivity labels in claude.ai.